The `review-proposals` skill in Anthropic's `commercial-legal` plugin (Commercial Counsel, in the anthropics/claude-for-legal repository) names three occasions for its use. One is when the playbook-monitor agent has surfaced proposals for updating the playbook. Another is when the user says "review playbook proposals" or "what playbook updates are pending". The third is when the user wants to step through deviation-driven playbook changes.